**A pairing session: which value should a Python handler test?**

Two developers were reading a handler for the Claude API Python SDK. The newer one had seen both `e.status_code` and `e.type` used on `anthropic.APIStatusError`, the exception class for non-2xx HTTP responses, and asked which one was correct.

"Either is valid," her colleague said. "A failed response can be sorted by its HTTP status number or by the error type string that the API sends. Every subclass of `APIStatusError` carries that string, and in Python you read it as `e.type`."

She wanted to know whether the SDK made up those names. He said that they are the API's own: a malformed request yields `"invalid_request_error"`, and a bad key yields `"authentication_error"`.

He then typed the case that their service needed, where too many requests and a busy API call for different handling:

```python
try:
    msg = client.messages.create(...)
except anthropic.APIStatusError as e:
    if e.type == "rate_limit_error":
        ...  # rate limiting
    elif e.type == "overloaded_error":
        ...  # overload
```

"One clause catches both, and the `if` and `elif` separate them," he said.

Her last question concerned two names that she kept confusing, since both meant that the call had been refused. He wrote them next to their numbers. `"billing_error"` goes with status 402 and signals a billing or payment problem. `"permission_error"` goes with status 403 and signals that the action is not allowed for the credential in use. Neither is retryable.

Before they moved on, he added that a network failure before any response raises `anthropic.APIConnectionError` in Python, which this clause does not catch and which needs its own `except`.